**I assumed only admins could change what Claude is told to do in our Slack channel. Do I have to file a request with IT every time?**

Not by default. In Claude Tag, each channel has a Configure page on claude.ai, opened from the **Configure** link in the footer of Claude's channel replies, and that page has a **Channel instructions** field. You can edit it yourself if you meet two conditions: you are in the Slack channel, and you are also a member of your company's Claude organization.

Your assumption holds in one case. An admin can restrict editing to admins, and where that has been done, ordinary members can't change the field.